**Q: We just found a hole that lets customers get around the limit in our Claude product, and honestly the fix is going to take a long while. Can we keep calling it non-promptable in the meantime?**

No. When a gap in the limit can't be closed promptly, treat your offering as promptable. Non-promptable status rests on limits that the product actually enforces over what end customers can send, what they can see, or both.

Treating it as promptable has practical consequences, since that classification carries its own requirements. Anthropic lists them in "Requirements for promptable and non-promptable offerings," so read that list and meet what it asks of a promptable offering. If you can fix the gap promptly, do that instead.